A podcast production tool uses a Claude assistant to draft show notes. Editors keep revising its instructions, and the developer wants the nightly job to run the exact revision she tested. Her workaround so far is a duplicate assistant that nobody may touch.

Agents in Claude Managed Agents are versioned, and a session can name a specific version. In the Anthropic Go SDK, the session's `Agent` field is a `BetaSessionNewParamsAgentUnion`. Its `OfString` variant takes only an ID, so she switches to the typed `OfBetaManagedAgentsAgent` variant:

```go
ref := anthropic.BetaSessionNewParamsAgentUnion{
    OfBetaManagedAgentsAgent: &anthropic.BetaManagedAgentsAgentParams{
        ID:      agentID,
        Version: anthropic.Int(testedVersion),
    },
}
```

`agentID` and `testedVersion` are values she stored, and `ref` goes into the `Agent` field of `anthropic.BetaSessionNewParams` for `client.Beta.Sessions.New`.

The field name depends on the SDK release. Go SDK 2.16.0 and earlier call it `OfBetaManagedAgentsAgents`, with a trailing "s", while later releases use the singular name shown above.